To read a person's current email address after they have signed in with Claude, a Beta Service, an app can refresh with `email` among the scopes and take the address from the new ID token. That token won't say whether the address is verified. At sign-in, a missing `email_verified` is treated as unverified, but refreshes always omit the claim, so its absence there proves nothing either way. The value delivered is the refreshed `email` claim, which is up to date but comes without verification status.